Reviewing a colleague's pull request for a sports league's scheduling app, Farid notices that three different "say yes" moments in the AI recap flow all call the same method. He suspects a copy-and-paste mistake.

In the Smart Summary example for the Zoom Meeting SDK for Windows, found in the partner-built Zoom plugin in Anthropic's knowledge-work-plugins repository, each approval callback has its own handler type and its own method. Smart Summary is AI Companion's meeting summary feature. A request to enable it is answered with `ContinueApprove()`, a request to start it with `Approve()`, and the enable action callback with `Confirm()`.

```cpp
void onSmartSummaryEnableRequestReceived(
    IMeetingApproveEnableSmartSummaryHandler* handler) override {
    if (handler) handler->ContinueApprove();
}

void onSmartSummaryStartRequestReceived(
    IMeetingApproveStartSmartSummaryHandler* handler) override {
    if (handler) handler->Approve();
}

void onSmartSummaryEnableActionCallback(
    IMeetingEnableSmartSummaryActionHandler* handler) override {
    if (handler) handler->Confirm();
}
```